The coordinator of a volunteer food bank wants a small tool with two buttons: one that shows the current Zoom to-do list and one that adds a new item after a planning call. The developer helping her needs to know which calls sit behind those buttons.

In the Zoom Tasks API, both actions use the same path, `/tasks/items`, and the HTTP method decides what happens. According to the Tasks reference in the partner-built Zoom plugin from Anthropic's knowledge-work-plugins repository, GET lists tasks under operation ID `getMyTasks`, and POST creates a new task under operation ID `createTask`.

```
GET  https://api.zoom.us/v2/tasks/items
POST https://api.zoom.us/v2/tasks/items
```

Because scopes are defined per operation, the developer should check the Zoom API Hub page for each of the two operations to find its exact scopes.